A log shipper for a ski resort's snow-report agent keeps only the JSON lines from the live feed and throws the rest away. The developer worries that the saved records no longer say what kind of thing each one is.

Nothing is lost. The Claude Managed Agents server-sent events (SSE) stream, read from `/v1/sessions/$SESSION_ID/events/stream` with the beta header `anthropic-beta: managed-agents-2026-04-01`, states the event type twice: on the `event:` line and again as `type` inside the JSON on the `data:` line.

```
event: session.status_running
data: {"type":"session.status_running","id":"sevt_...","processed_at":"..."}
```

The same pairing shows on `agent.message` and `session.status_idle` events. A shipper that stores only the `data:` payload can sort records by their `type` field, while a parser that dispatches on the `event:` line sees the identical name there.